Before any code exists, a product designer named Hana has to mock up a recipe-ordering card in both light and dark themes, and she needs the actual colors it will have inside Claude.

The card will be an MCP App, an interactive interface within Claude's conversation, which receives color tokens from the host client as CSS custom properties. Four core tokens have these values:

| Token | Light mode | Dark mode |
| :- | :- | :- |
| `color-background-primary` | `#FFFFFF` | `#30302E` |
| `color-background-secondary` | `#F5F4ED` | `#262624` |
| `color-background-inverse` | `#141413` | `#FAF9F5` |
| `color-text-primary` | `#141413` | `#FAF9F5` |

`color-background-inverse` and `color-text-primary` share the same pair: near-black in light mode and off-white in dark mode. Hana can put these hex values in her mockups. In the built app, the developer references the token names, as in `var(--color-background-primary)`, because the tokens adapt to light and dark mode automatically.